Halfway through drafting a grant application, Amara realizes that she always wants British spelling from Claude, starting with the chat she will open in ten minutes. Her nonprofit is on Claude's legacy memory experience, used by a small number of Team and Enterprise organizations. She assumes she must wait a day, because the memory summary, Claude's synthesis of her chat history, refreshes every 24 hours.

No wait is needed. With legacy memory on, she can change the memory summary from inside a chat by telling Claude what to remember, such as "Remember that I write in British English." Claude updates the summary without her leaving the conversation. An edit made this way applies immediately to her next conversation, ahead of the daily synthesis.